**Handover notes for an AWS team that runs Claude Haiku 4.5**

*What you are taking on.* Our product-description generator calls Claude Haiku 4.5, which Anthropic released on October 15, 2025. Its status reads Active (legacy). It still works, and it will not be retired sooner than October 15, 2026. Keep that date in the planning calendar as the earliest possible retirement.

*Three AWS routes, three strings.* People here say "the AWS one" loosely, so ask which they mean.

| Route | Model ID for Claude Haiku 4.5 |
| :-- | :-- |
| Amazon Bedrock | `anthropic.claude-haiku-4-5` |
| Amazon Bedrock (bedrock-runtime) | `global.anthropic.claude-haiku-4-5-20251001-v1:0` |
| Claude Platform on AWS | `claude-haiku-4-5` |

The `bedrock-runtime` endpoint is the one with the InvokeModel and Converse APIs, and it takes the long Bedrock-style ID. Change the ID whenever you change the route.

*Local experiments.* Developers prototype against the Claude API directly. There, `claude-haiku-4-5` is a convenience alias, and it resolves to the pinned snapshot `claude-haiku-4-5-20251001`. Either spelling reaches the same snapshot. The undated string happens to match the Claude Platform on AWS ID, and Microsoft Foundry uses it too, so a log line containing it does not identify the platform.

*If the business adds another cloud.* Beyond the Claude API and the three AWS routes, Claude Haiku 4.5 is available on Microsoft Foundry, Claude Models on Google Cloud (Google managed) and Claude Models on Google Cloud (Anthropic managed). That makes seven platforms in all.